**The `--desktop` flag in Claude Code: sign-in requirement**

`--desktop` is a Claude Code flag that works only when you are signed in with a Claude account. If you pass it without that sign-in, Claude Code responds with this error:

```
--desktop requires signing in with a Claude account
```

The message states the missing condition directly, so signing in with a Claude account is what the flag needs before it can be used.